**When people learn that their Claude account is being claimed**

Holders of personal Claude accounts on a company domain get an email and see a banner inside the product immediately after a Claude Enterprise admin confirms a domain claim. Before giving that confirmation, the admin has seen the full list of affected accounts with a CSV export option, a breakdown of who is and isn't in the identity provider, and warnings about possible problems. These screens make up the flow that runs when the admin enables domain capture, a step that can't be reversed.